A valid Zoom meeting number has 10-11 digits, and that is what the Zoom plugin's Windows Meeting SDK quick reference says to verify when an invalid number produces `MEETING_FAIL_MEETING_NOT_EXIST`. A wrong password, or a missing one, produces `MEETING_FAIL_PASSWORD_ERR` instead. If the application has joined but no video frames arrive, two calls need to be made after joining the meeting, `StartRawRecording()` and `Subscribe()`. The first is made on the meeting's recording controller:

```cpp
IMeetingRecordingController* recordingCtrl = meetingService->GetMeetingRecordingController();
recordingCtrl->StartRawRecording();
```